A trivia night app's AWS administrator believed that she had shut off keys that last for months. Then an old question-writing script, which calls `Converse`, kept working with one of them. Her policy mentioned only `bedrock-mantle`.

Those keys are long-term bearer tokens, which AWS calls Amazon Bedrock API keys. One token is valid on both Amazon Bedrock endpoints: `bedrock-mantle`, where Claude in Amazon Bedrock serves the Messages API, and `bedrock-runtime`, home of `InvokeModel` and `Converse`. Denying the token on one endpoint leaves the other open.

Each endpoint has a separate IAM action and condition key, so the policy needs two Deny statements:

* For `bedrock-mantle`, deny `bedrock-mantle:CallWithBearerToken` with the key `bedrock-mantle:bearerTokenType`.
* For `bedrock-runtime`, deny `bedrock:CallWithBearerToken` with the key `bedrock:bearerTokenType`.

The missing statement is the second. Its action and key begin with `bedrock:`, not with the endpoint's name.